# Troubleshooting a pane in a Claude Code mod

This entry covers panes opened by a Claude Code mod, a plugin whose JavaScript hooks draw in the interface. The examples assume `const PANE = 'hello-tabs'`.

## The pane opens but shows nothing

`$.ui.open` announces the pane to Claude Code and draws no content. Content comes from the `ui.render` event, which Claude Code fires whenever it is about to draw a render site, meaning a place a mod can draw, such as a pane, the band above the prompt or the spinner. After the pane opens, Claude Code fires that event to ask what belongs inside. Add a hook that returns an element tree:

```javascript
on('ui.render', { component: 'Pane' }, async ($, e, next) => {
  if (e.requestId !== PANE) return next(e)
  const { Text, Box } = $.ui.resolve(e)
  return Box({ flexDirection: 'column', children: [Text({ children: ['Hello'] })] })
})
```

If the hook exists already, confirm that `PANE` equals the `id` passed to `$.ui.open`.

## My content appears in another mod's pane

The filter `{ component: 'Pane' }` matches every pane Claude Code draws, including panes of other mods. The first line of the hook above is the guard: `e.requestId` holds the `id` the pane was opened with, and returning `next(e)` on a mismatch leaves foreign panes untouched.

## The pane lacks the keyboard, or Esc should close it

Check the options in the `command.run` hook:

```javascript
on('command.run', { command: 'hello-tabs' }, async ($) => {
  await $.ui.open({ id: PANE, title: 'Hello tabs', focus: true, closeOnEscape: true })
  return {}
})
```

`focus: true` hands the keyboard to the pane, and `closeOnEscape: true` makes Esc close it. The `{}` return value keeps the transcript free of output from the command.